Claude projects keep their own model selection: Claude remembers the model each user last picked in each project. When an Enterprise organization turns on "Always start with the default model and effort level," new projects start on the default model, and so do new Cowork tasks in a project. Existing chat projects are not overridden and still start on the model the user last selected in that project.